The Claude API's tunnel certificate endpoints are Create Tunnel Certificate, List Tunnel Certificates, Get Tunnel Certificate and Archive Tunnel Certificate. All four sit under an organization tunnel's `certificates` path, and the beta reference marks every one of them Deprecated.

```
POST /v1/organizations/tunnels/{tunnel_id}/certificates
GET  /v1/organizations/tunnels/{tunnel_id}/certificates
GET  /v1/organizations/tunnels/{tunnel_id}/certificates/{certificate_id}
POST /v1/organizations/tunnels/{tunnel_id}/certificates/{certificate_id}/archive
```